**Briefing: cubic and its reported results with Claude**

cubic is an AI-powered code review platform. It uses Claude to help engineering teams ship high-quality code faster. The company was founded by former Instagram and Meta engineers, and its two founders are Allis Yao and Paul Sanglé-Ferrière. Yao previously led engineering teams at Instagram and Meta.

**Model choice.** cubic selected Claude Sonnet 4 for the platform, and two capabilities drove the decision. One was the model's ability to work with development tools. The other was its well-calibrated confidence assessment, meaning that the confidence it states can be relied on as an indicator.

**Reported results.** Anthropic's customer case study on cubic gave three headline figures:

| Measure | Reported result |
|---|---|
| Time to first review | 2 minutes instead of 2 hours, a 60x faster feedback cycle |
| Shipping speed | 28% faster after two weeks of using cubic |
| Reception of AI-generated comments | 98% received positive developer feedback |

**Reading the figures.** Each number measures something different. The 60x figure concerns the wait for a first review, which fell from 120 minutes to 2. The 28% figure concerns how quickly teams shipped code, applies after two weeks of use, and came with the statement that teams maintained high quality standards. The 98% figure describes how developers responded to the review comments that the AI wrote on cubic.